Your organization's primary owner is who to approach when the Claude Tag API (beta, Claude Enterprise only) turns down a request because of the type of key it carried. The key in the `x-api-key` header has to be an Enterprise Admin API key owned by the whole organization. When what was sent doesn't meet that description, the request is refused with a `403` access error whose `error.details.error_code` is `organization_level_scoped_api_key_required`.